Somewhere in last week's hour-long recorded sales meeting, the team discussed a discount, and Hiro, the account manager, cannot remember when or what was decided.

The video-search skill in the VideoDB plugin, listed in the Claude marketplace, finds a moment in a video or answers a question about it. It searches inside a single video, across a library, or in a meeting recording, for requests like "find where they talk about pricing".

A matching command does the same job when typed directly:

```
/videodb:find <YouTube link, URL or m- id> <what to look for, or a question>
```

The first argument identifies the video by YouTube link, URL or m- id (an identifier beginning with m-). The second is either something to look for or a question. Hiro can pass the recording's URL and ask what discount the team agreed on.